**Pre-flight checklist for the Google Cloud administrator supporting Claude CMEK**

Use this list when a colleague asks you to prepare a Google Cloud project for Anthropic's customer-managed encryption keys (CMEK), the feature through which Claude uses a Cloud KMS key that your organization owns.

1. **Turn on the Cloud KMS API.** It is a prerequisite for the Google Cloud half of the setup.
2. **Confirm your own permissions.** You must be able to create key rings and keys and to set IAM policy on them. `roles/cloudkms.admin` covers this, as does an equivalent.
3. **Switch on Data Access audit logs for Cloud KMS.** Enable both Data Read and Data Write. Google Cloud leaves them off by default, and they are what makes Cloud Logging record Anthropic's use of the key.
4. **Look for domain restricted sharing.** An organization that enforces `constraints/iam.allowedPolicyMemberDomains` blocks the grant to Anthropic's service account. Either add a project-level exception or allow Anthropic's Cloud Identity customer ID. Anthropic supplies that ID when you contact them.
5. **Record the principal.** The grant goes to this service account:

   ```text
   anthropic-cmek-client-us@gcp-anthropic-cmek-clients.iam.gserviceaccount.com
   ```

   An address that arrives by email or chat must never be used in its place.
6. **Plan two role bindings.** The service account receives Cloud KMS CryptoKey Encrypter/Decrypter (`roles/cloudkms.cryptoKeyEncrypterDecrypter`) and Cloud KMS Viewer (`roles/cloudkms.viewer`).
7. **Scope those bindings to the key.** In the Google Cloud console's **Grant access** dialog, the **Resource** field should show the key and not the key ring or the project.